An MCP server defined in a `managed-mcp.json` file could start loading after a third-party (3P) deployment updated to Claude Desktop v1.46388.1, even though an allowlist had excluded it before. Administrators who want it to stay off use `deniedMcpServers`. The cause was a change on 2026-09-04 that narrowed the allowlist to user-added servers only. That allowlist is Claude Code's `allowedMcpServers`, which lives in its `managed-settings.json` and is not part of the managed-configuration schema.